The finance director of a large home care provider is reviewing what it costs to keep staff on call through nights and weekends. He wants to know whether that spending can fall without leaving shifts empty.

Anthropic's case study on Zingage, an AI agent platform for home-based care that uses Claude as its reasoning layer, reports a result on both points. One Enterprise Medicaid agency cut its after-hours labor costs by 82% while maintaining 98% shift coverage. Zingage replaced an on-call rotation that had cost the agency $300K per year, at what the study calls a fraction of the cost. The director should read these figures as the outcome at a single Medicaid agency, since the 82% reduction is reported for that one customer.